**My plugin's scan came back `fail`. How do I find out why, and must I change the files?**

*I'm new to the Claude Plugins API. The version I uploaded shows a `content_scan` that is `completed` with `fail`, and I don't know where to look.*

Start with the `reason` field of the `content_scan` object. For a scan that is `completed` with `fail`, it gives the main concern that the scan found in the version's files. From there you have two options. The first is to change the files and store a new version of the plugin. The second is to accept the concern, which is done by allowing the failed scan in claude.ai. Confirm the `status` before relying on `reason`, since on an `errored` scan the same field means something else.